Still seeing a warning about approaching the usage limit in Claude can look like being cut off, but that is not the case for a Pro, Max, or Ultra subscriber who has usage credits enabled and funds available. The warning may stay visible for a short time at the moment usage moves to pay-as-you-go pricing. The subscriber's next request is processed on usage credits, and the text then changes to "Now using credits."